`call-prep` and `weekly-prep-brief` are the meeting preparation skills of the Common Room plugin for Claude. `call-prep` produces a company snapshot, per-attendee profiles, signal highlights, tailored talking points, likely objections and a recommended call outcome, and it prioritizes Gong/call recording activity. After the call, it logs activities, an account note and role tags from the transcript or the user's notes. `weekly-prep-brief` covers every external call in the next 7 days, with a company snapshot, attendee profiles, signals and recommended objectives per meeting.